# Terms used when an MCP tunnel changes certificate option

Four terms explain most of how a Claude Enterprise MCP tunnel moves from one certificate option to another.

**First install and second install.** The first install is the deployment that runs today, on Helm or Docker Compose. The second install is a new deployment on the same tunnel, set up with the new certificate option. The change consists of replacing one with the other, normally in two phases: add the second install, then remove the first. One exception exists. When three specific conditions about certificate authorities (CAs) all hold, the first install is removed early, before the second is set up.

**Both connected.** For part of the normal sequence, the two installs serve the tunnel together. Either one can receive any request during that time, so you can't assume that traffic stays on the old install or has moved to the new one. Each install also counts toward the tunnel limits.

**Tunnel client.** Pods and hosts are both tunnel clients. The count is taken across all installs on the tunnel, and above three a client can be refused. If the tunnel has two added Docker Compose hosts, remove one of them before you bring in the second install.

**First host.** An added Docker Compose host is added from a first host. After the change, the second install holds that role. It does so for hosts that you move over from the first install, and for hosts that you took out earlier, whether to respect the three-client total or to allow early removal. Hosts taken out earlier return only if the second install has passed the setup page's tool call test.